An organization that doesn't allow agent-written code to run outside a sandbox can disable dynamic workflows, a beta feature, on its self-hosted Claude Managed Agents server. Runs already in progress keep going afterward, up to the point where they complete or you end them. The switch belongs in the settings file, and `.env` is the wrong place for it. Nest `enabled: false` under `workflows`, then apply the change:

```yaml
workflows:
  enabled: false
```